**Why omitted fields reset when a multiagent setting changes type**

Leaving a field out of a Claude Managed Agents (beta) update usually preserves its stored value, but switching a setting such as `subagents` from disabled to enabled, or the reverse, works differently. The whole stored setting is replaced, and anything you omit from it falls back to its default. The trigger is sending the setting with a different `type` while the `multiagent` block remains `multiagent_20261001`. Two requirements apply to these updates: include `type` on each object you send, and include `model` whenever `advisor`, the model the agent consults for guidance, is enabled. This block type is unavailable on Amazon Bedrock.